**One success check for all four delete calls?**

*My Python helper for the Claude Compliance API does this after every delete, whether it's a chat, file, or project. Reviewer flagged it. Why?*

```python
confirmed = body["type"] == "claude_chat_deleted"
```

Checking `type` is the right instinct. Each successful delete returns a small confirmation envelope with an `id` and a `type` discriminator, and you should read `type` before treating the delete as confirmed. The hard-coded value is the problem. `claude_chat_deleted` is what Delete chat returns, and it applies to that endpoint only. For Delete file, Delete project document, and Delete project, take the exact value from each endpoint's response schema in the API reference and pass it in:

```python
def is_confirmed(body, expected_type):
    return body.get("type") == expected_type
```